**Closed calls in a self-hosted sandbox (Managed Agents)**

A closed call doesn't reliably prevent an action in a self-hosted sandbox. In a Claude Managed Agents session (beta) with async tools, the server closes a script's call by writing a result with `is_error` set to `true`. A worker in a self-hosted sandbox can still run that call afterward, such as when it next claims the session. Don't treat the close as a guarantee that the tool won't run there.